**Clearing out pictures when a repair ticket closes**

A bicycle repair chain attaches photos of worn parts to each ticket and has Claude Haiku 5.5 describe the damage. Owen is writing a tidy-up job that clears everything related to a finished ticket, and he cannot find how to remove the images already sent to Claude.

Images passed directly to Claude cannot be deleted by the sender; how long they are kept follows Anthropic's API data retention terms. The exception is the Files API, where an image is uploaded once and referenced in Messages API requests by its `file_id`. Images uploaded that way can be deleted there, so Owen records each `file_id` on the ticket for his job to use. Amazon Bedrock and Claude Models on Google Cloud (Google managed) accept only base64 sources, so `file_id` references are unavailable on them.

Uploaded images are not used by Anthropic to train models.